More complicated infrastructure, the possibility of uneven load and difficult horizontal scaling are what operators of a stateful Model Context Protocol (MCP) service faced when they pinned each client to the one server holding its session. The pinning technique is called sticky sessions. SEP-2575, "Make MCP Stateless" (created 2025-06-18), describes workarounds of this kind as complex and fragile and counts them among its reasons for making stateless MCP the default.